A nurse assembling evidence for a prior-authorization request needs to point the reviewer to the exact wording behind each lab value, along with where it sits in the chart and what unit was used. The clinical-note-extract skill in Anthropic's anthropics/healthcare GitHub repository attaches three fields to an extracted entry that serve this. `span` holds the verbatim text from the note, with enough context to be unambiguous, typically the containing phrase or sentence. `location` gives the section header and/or approximate line. `unit`, for numeric values, is the unit as written in the note, or null if the note stated none. When a clinician wrote a number with no unit beside it, the nurse will see a null `unit` on that entry, since the skill records only what the note says.